Anthropic's Zero Trust for AI agents guide states that anomaly detection depends directly on the behavioral baselines an organization has established for its agents. A baseline is the picture of an agent's normal behavior, and without a clear one there is no reference point for identifying what qualifies as abnormal. The guide adds that the stronger the baselines are, the more effectively detection can distinguish genuine threats from routine variation.